**What happens when I ask Claude to check the criteria in tests/kane/ with Kane CLI Agent Tests?**

That request matches the `run-kane-tests` skill, one of five in the Kane CLI Agent Tests plugin on the Claude marketplace. The skill is meant to be used only when the user asks to run, execute, verify or check one of three things: end-to-end tests, agent tests, or the criteria in `tests/kane/`. Tests written in the repo's own framework are run with the repo's own runner. The plugin as a whole is local by default, and real-browser runs with Kane CLI remain off until you allow them.